A procurement analyst believes supplier contract review could suit an AI agent, and her manager asks how she would test that belief. Anthropic's forward deployed engineering (FDE) team offers a definition and a checklist in "How Anthropic's engineers turn ideas into AI agents" (December 7, 2026). A good agent-shaped use case, it says, both leverages the reasoning capabilities of models and provides the business with real impact. Once simpler options have been ruled out, the team applies its "should this be an agent?" checklist, which has two halves. Technical shape asks, "can an agent do this work well?" Commercial shape asks, "should we build it?" If the answer is yes, or mostly yes, across the checklist, the team advises an agent build. The analyst therefore needs to make both a technical and a commercial case.